An engineer building an internal architecture-advice bot wants to choose how many tokens Claude spends on each answer, but he can't find where that setting goes in a request.

The control he needs is the effort parameter, which trades response thoroughness against token use. In the Claude Messages API it lives at `output_config.effort`, meaning an `effort` key nested inside the request's `output_config` object. With the Python SDK, a request to Claude Opus 5.6 at `medium` looks like this:

```python
client = anthropic.Anthropic()

response = client.messages.create(
    model="claude-opus-5-6",
    max_tokens=4096,
    messages=[
        {
            "role": "user",
            "content": "Analyze the trade-offs between microservices and monolithic architectures",
        }
    ],
    output_config={"effort": "medium"},
)

for block in response.content:
    if block.type == "text":
        print(block.text)
```

The setting is optional. If he sends no value, the request runs at the default level of whichever model he named.